On Friday afternoon, an organization owner at a meal-kit company lifted the lock on Claude's Slack settings to disconnect an unused workspace, then left for the weekend. By Monday, someone had rewritten Claude's instructions in the recipe-testing channel.

The lock was Claude Tag read-only mode, an organization setting that makes claude.ai and Slack refuse most manual Claude Tag changes. Turning it off was necessary, since disconnecting a workspace has no Claude Tag API endpoint. Once off, though, the mode refuses no manual changes of any kind until an owner turns it back on.

The fix has two parts. An owner re-enables **API / Terraform read-only mode** on the **Advanced** tab of Claude Tag's **Slack** page; no endpoint can do that step. The company's scripts then set the instructions again, because the manual edit stands until they do. The Claude Tag API is in beta, for Claude Enterprise organizations only.